**Q: My worry is that extending a model wipes out what's already there. Is there a concrete case showing what Claude kept?**

Claude Academy's inherited-spreadsheet example shows one. Claude was given a SaaS revenue model and added Q1 2026 through Q3 2026 in columns J through L across all tabs. It preserved all 348 original formulas and cross-sheet references, the Legend tab, the existing cell comments, and the color coding conventions throughout. In that workbook, blue marked hardcoded inputs, black marked same-sheet formulas, green marked formulas pulling from other tabs, and yellow highlighting marked key assumptions to review each quarter. Claude also suggested a check: change Enterprise churn in the Assumptions tab and watch it cascade through all tabs.